**Can people use my skill update right away?**

*I edited a skill in our Claude Enterprise organization, which has security scanning on. I figured only brand-new skills have to wait for a scan, and updates go live immediately.*

Updates wait too. Under skill and plugin security scanning, neither a new skill or plugin nor an update to an existing one can be used until its scan ends in a pass or a warning. Scans usually take 1–2 minutes.

What members have in the meantime depends on what the skill or plugin says. If it states that the previous version is still available, members carry on with that earlier version until the update passes or ends in a warning.